**Q: I'm running Claude apps gateway on ECS Fargate. Where do I find its audit trail? Is there a separate audit log to wire up?**

In the AWS worked example, the gateway's stderr carries both its audit events and its operational logs, so one CloudWatch log group, `/ecs/claude-gateway`, collects both. Claude apps gateway is the private HTTPS endpoint through which developers' Claude Code sessions reach Claude models, here on Amazon Bedrock. Create the log group alongside the ECS cluster:

```bash
aws ecs create-cluster --cluster-name claude-gateway
aws logs create-log-group --log-group-name /ecs/claude-gateway
```

Set retention with a separate call, since CloudWatch otherwise keeps the logs forever. This setup is a working example for customer-managed infrastructure rather than a supported production deployment, so adapt it to your environment.